Mei runs infrastructure alone at a small game studio on Google Cloud and doesn't want to look after a cluster. She would like the sign-in service for her team's Claude Code to run serverless, without a cold start hitting the first request.

The Claude apps gateway works on Cloud Run. Its `listen.port` defaults to `8080`, which matches Cloud Run's default `PORT`, so Mei can leave it alone. She can instead set this in `gateway.yaml`, the gateway's config file:

```yaml
port: ${PORT}
```

She mounts the config as a secret volume. She also sets `min-instances: 1` on the service, which avoids a cold OpenID Connect (OIDC) discovery against the identity provider on the first request. Lambda and Cloud Functions don't work as alternatives, because the gateway is a long-running HTTP server.